Two settings on the Claude for Government Config page can behave differently when both a tenant and an organization give them values. One may be replaced by the lower level, another may only be tightened, a third may gather entries from every level, and a fourth turns a whole product on or off. These behaviors belong to simple values, restrictions, collections, and product switches respectively. The fixed property that assigns a setting its combining rule is its kind.